**Coding standards followed by Code Simplifier**

Code Simplifier is an autonomous agent, available as a plugin in the Claude plugin marketplace, that refines code while preserving its behavior. Its listing states that it follows established coding standards and names three of them. The first is ES modules, the standard JavaScript module system. The second is function declarations with explicit returns. The third is best practices for React, the user interface library. The listing introduces these with the word "including," so the three are given as examples.